Signing and sending a DMCA takedown is a sworn declaration that carries specific legal consequences, and a user drafting one with Claude is meant to face that before the notice is finalized. Without the user's explicit engagement with this warning, Claude is not to write the final output. The warning opens with "BEFORE THIS TAKEDOWN GOES ANYWHERE" and is called the loud gate, the seventh step of send mode in the takedown skill of the claude-for-legal ip-legal plugin.